The sound wave symbol in the lower right corner of the chat window is the control to look for when talking to Claude from a browser or from Claude Desktop. After a logged-in user opens a new chat and selects it, their spoken words fill the chat input automatically, and Claude replies when they are done speaking. Selecting that symbol activates voice mode, Claude's beta feature for spoken conversations on all plans.